**How deep should the migrated request think?**

Once a Claude API request leaves extended thinking, the token count that set its depth, `budget_tokens` within `thinking`, is gone, and a level has to be picked in its place. Two inputs drive the choice: the level recommended for the model, which is where to start, and a comparison of levels run on the team's own evaluations. The size of the previous budget is not an input. Whatever level wins is written to `output_config.effort`, the depth control of adaptive thinking.